Two contributors to an open-source podcast show-notes plugin disagree in a pull request. One picks out Claude's reasoning from a response by comparing a string, the other by testing the object's class, and each suspects the other's version is wrong. The project checks its PHP with PHPStan, a static analysis tool.

Both tests correctly identify a thinking block, the content block holding Claude's extended thinking, in the Anthropic PHP SDK:

```php
use Anthropic\Messages\ThinkingBlock;

foreach ($message->content as $block) {
    if ($block->type === 'thinking') { /* works */ }
    if ($block instanceof ThinkingBlock) { echo $block->thinking; }
}
```

The difference lies in analysis. `$message->content` is an array of polymorphic blocks, and `instanceof` narrows `$block` to `ThinkingBlock` for PHPStan. A project that runs PHPStan has that reason to choose the class test, while the string comparison remains a valid check.